**I grab the media stream right after creating my Zoom Video SDK web client, before joining. That's fine, isn't it? Video is blank but nothing throws.**

That ordering is the problem. According to the Video SDK web reference in the partner-built Zoom plugin (anthropics/knowledge-work-plugins), video that doesn't display and gives no error, a silent failure, comes from calling `getMediaStream()` before `join()` has completed. The fix is to follow the SDK lifecycle order exactly: create the client, initialize it, join the session, and only then get the stream.

```javascript
import ZoomVideo from '@zoom/videosdk';

const client = ZoomVideo.createClient();
await client.init('en-US', 'Global', { patchJsMedia: true });
await client.join(topic, signature, userName, password);

// CRITICAL: getMediaStream() ONLY works AFTER join()
const stream = client.getMediaStream();
await stream.startVideo();
```

The `await` on `join()` makes sure that it finishes before `getMediaStream()` runs.